Object-level logging for an Amazon S3 bucket is an additional step in an Enterprise Frontier Safeguards (EFS) audit. EFS is in beta on Claude Platform. The basic check opens AWS CloudTrail **Event history** in `us-east-2` and reviews `AssumeRole` calls into the IAM roles that your setup created. Recording reads, writes and deletes of the objects in the bucket goes beyond that check and has to be arranged separately.